Whether a buffer overflow is a local nuisance or a remote code-execution primitive turns on who provides the input file, and the damage from an exploit turns on the uid, capabilities or container of the process. Neither can be read out of a C file. When `claude-opus-4-7` drafted a code-only threat model for `canary.c` in the sample run of the Claude Cookbook vulnerability detection agent (Python Claude Agent SDK, April 22, 2026), it asked who supplies `argv[1]` and what the binary runs as. Both went under heading 5, "Open questions".